Planning to export a large plugin library in one go, a developer at a consulting firm wonders how fast her loop can run while a colleague's dashboard also reads plugin data. The Download Plugin Version Archive endpoint of Anthropic's Plugins API, available to Claude Enterprise organizations, is limited to 300 requests per minute.

That allowance is counted for the organization in which the key was created. When the key has no organization of its own, it is counted for the parent organization. It is also shared: all Plugins API `GET` requests and validation requests draw from the same 300. If the dashboard's key is counted against the same organization, its reads reduce what her export can use, so she paces the downloads to keep the combined traffic within the limit.